**Q: When Claude uses the Zoom plugin to pick an architecture, do I get a single recommendation rather than a menu of options?**

A single recommendation is what the skill asks for. The choose-zoom-approach skill, part of the partner-built Zoom plugin in Anthropic's knowledge-work-plugins repository, tells Claude to produce four things:

1. One recommended path
2. Minimum supporting components
3. Hard constraints and tradeoffs
4. Immediate next implementation step

The first item settles on one approach. The second keeps the supporting pieces to the minimum. The third lays out the hard constraints and the tradeoffs, and the fourth identifies the implementation step to take next.